Counts don't match in a PHP dashboard at a property-maintenance software firm: the per-client view shows fewer review items for one landlord than the team expected. The firm offers Enterprise Frontier Safeguards (EFS) and holds that landlord's storage bucket, which makes reviewing the landlord's Safety Cases the firm's job.

The dashboard narrows its poll for Safety Cases by passing the landlord's user profile ID as the `user_profile_id` query parameter, written `userProfileID` in PHP, `userProfileId` in Java, and `UserProfileID` in C# and Go. That filter is the right tool for narrowing, but it can miss a Safety Case.

To check, the developer lists Safety Cases without the filter and compares the landlord's ID with each `transcripts[].user_profile_id`, which is `transcripts[].userProfileID` in PHP. Any match absent from the filtered results is one that the filter missed.